**I assumed that if Google Cloud won't give me fast mode in Claude Code, the session just errors out. Is that right?**

That's mistaken. When you use fast mode in Claude Code on Google Cloud and Google Cloud refuses it, Claude Code falls back to standard speed. Anthropic described this fallback in its November 10, 2026 changelog entry, the same one that announced fast mode on Google Cloud with Claude Fable 5.2 in the Global, US, and EU regions. So a refusal from Google Cloud's side changes the speed you get to the standard one. Fast mode on Google Cloud requires Claude Code 2.1.322 or later.